**Q: Midway through a Thread on the Claude Messages API I changed some request fields, and the call failed with a fingerprint error. Can't each turn have its own settings?**

Not for every field. Some fields must stay the same across a Thread's turns. When one differs from the value stored with the Thread, `POST /v1/messages` returns HTTP 400 with the code `thread_fingerprint_mismatch`, and the error message names each field that differs.

If the change was accidental, send the stored values again. If you do want the new values, replay the full conversation with this in the request body, which is the way to change them:

```json
{"thread": {"type": "create"}}
```